The `--event` flag of `ant beta:sessions:events send` carries the event that Anthropic's `ant` CLI delivers to a Claude Managed Agents session, and `--session-id` identifies that session. A user message has type `user.message` and a `content` list holding a text block:

```sh
ant beta:sessions:events send --session-id "$SID" \
  --event '{type: user.message, content: [{type: text, text: "Summarize X"}]}'
```

Anyone planning to watch the session live should open the event stream first. `ant beta:sessions:events stream` delivers only events emitted after it opens, so sending first risks missing early ones.